# Pairing in Claude Tag and what it covers

Claude Tag, Claude's presence in Slack as `@Claude`, depends on a *pairing*: a link between a Slack workspace and a Claude organization on a Team or Enterprise plan. Without one, a mention or direct message gets the reply "This workspace isn't set up for Claude Tag yet." The remedy is the pairing flow, in which a Slack workspace admin runs `@Claude connect`.

The wording depends on who sent the message. A workspace admin sees the `@Claude connect` suggestion along with a settings link. Anyone else is told to ask a Slack workspace admin to run the command and receives no link.

Slack Enterprise Grid complicates coverage because it holds several workspaces. In a channel shared across Grid workspaces, none of which is paired, the reply reads: "None of the Slack workspaces this channel is shared with is set up for Claude Tag yet. A workspace admin can set one up here."

One-to-one direct messages on Grid follow a different rule: they go by each user's home workspace, not by the workspace that was paired. A person homed in a Grid workspace outside the pairing is redirected to setup instructions in DMs even after connecting their account, although channels in the paired workspace behave normally.

Pairing the entire Grid closes that gap. When a Grid Org Owner or Org Admin sends `@Claude connect`, Claude returns two codes. The code that begins with `enterprise_` is the Grid-wide one and is the one to redeem in the pairing step; the code that begins with `workspace_` is the workspace code.